Three of the seven platforms that support tracing for Claude list a second traceable API beyond the Messages API. They are Claude Models on Google Cloud (Anthropic managed), Claude Platform on AWS and the Claude API. On them, on all models, an agent session can be recorded with OpenTelemetry spans, the steps of a trace, including a turn span for each agent turn. That second API is Managed Agents, and no other platform lists OpenTelemetry tracing for it.